**Q: Our database already has a unique ID for every customer. Can I just send that to Claude instead of keeping track of a separate user profile ID?**

Not at present. When you create a user profile (the opaque identifier that marks an end customer's traffic on a platform built on Claude), Anthropic returns an ID, and that returned ID is the one your requests must carry. Save it, for example next to the customer's record, and include it on each request you make for that customer. Your existing customer ID still has a place: you can attach it to the profile as a reference. It can't replace Anthropic's profile ID on requests.